**Working out why a cloud scheduled task failed**

The reason for a failed run could be read in History from December 1, 2026, while the list flagged a last run that had failed, never ran or was waiting for input. A removed connector, or one still needing to be connected, was labeled on the task's own page, and most cloud runs, though not all, carried a link back to their task. These were scheduled task improvements to Claude Code on the web in release 2.1.334.